**My agent adds only one short message per turn. I assumed the Claude API bills input for just that new message. Why are my input token counts so large?**

Each turn of an agentic task sends far more than the newest message. The request carries the whole conversation so far: the system prompt, the tool definitions and every earlier turn. That conversation gets longer as the task proceeds, so later requests are bigger than early ones. In a 40-turn task, the first turn is transmitted 40 times. A long system prompt or a large set of tool schemas is likewise sent on every turn. Prompt caching is the first remedy. The repeated content still travels with each request, but the cached part is billed at the model's cache-read rate.